**`AsyncStreamResponse#onCompleteFuture()` and Anthropic Java SDK 0.3.0**

`AsyncStreamResponse#onCompleteFuture()` was added to the Anthropic Java SDK in version 0.3.0, released on 2025-02-21. That release also supported `JsonField#asX()` for known values and updated the enum `asX` methods. In addition, 0.3.0 removed checked exceptions from the client. Checked exceptions are the kind that the Java compiler requires a caller to catch or declare.